**`rbac_role_permission` objects**

`rbac_role_permission` is the `type` value on every item in the `data` array returned by the Claude API's List RBAC Role Permissions endpoint (Claude Enterprise organizations only; RBAC means role-based access control). Each item has two other fields: `action`, a string naming what the permission grants, and `resource`, an object describing what the permission applies to.

```json
{
  "action": "use",
  "resource": {
    "organization_id": "3c4f5e6d-7a8b-49c0-9d1e-2f3a4b5c6d7e",
    "type": "organization"
  },
  "type": "rbac_role_permission"
}
```